Authentication on Claude Platform on AWS accepts SigV4 (requests signed with AWS IAM credentials) or an API key. OAuth is not supported. Claude Managed Agents follows the same approach for workers on self-hosted environments: a worker authenticates with AWS IAM (SigV4) or with an API key generated in the AWS Console. It does not use an environment key, and environment keys generated in the Claude Console don't work against the Claude Platform on AWS endpoint.